Priya keeps a small Python script that asks an agent about a build, and every follow-up question means retyping the whole background because the agent starts fresh. The Claude Cookbook's Observability Agent notebook (published September 12, 2025) shows a tidier pattern. Its `send_query` function is the cookbook's own wrapper, imported from `observability_agent.agent`, around an agent built with the `claude_agent_sdk` Python package. The first turn is an ordinary call, and the second turn adds `continue_conversation=True`:

```python
from observability_agent.agent import send_query

result1 = await send_query("What's the current CI status for facebook/react?")

result2 = await send_query(
    "Are there any flaky tests in the recent failures? You can only make one tool call.",
    continue_conversation=True,
)
```

Priya only needs the flag on the follow-up. Because `send_query` lives in the cookbook's module, she imports it from there.